Halfway through a pilot, the trend lines for chat and Cowork at a pharmaceutical distributor bend downward, while total spending stays flat. The developer behind the dashboard wonders whether to reload older days in case they were relabeled as well.

The pilot users switched to Chat and Cowork unified, which brings Cowork's features into claude.ai chat. Once a user starts using it, the Claude Enterprise Analytics API moves that user's usage out of the chat and Cowork figures and into the Chat and Cowork unified figures. Usage from days before the user started stays under chat or Cowork, so history is not relabeled. Organization-wide figures, such as total token usage, total cost and overall active user counts, do not change because of the move. The dashboard needs a third line for `chat_cowork_unified`, and questions about overall adoption are best answered from the organization-wide figures.